**Q: I don't like surprises on an invoice. With server-side fallback on the Claude API, can I pin down which models might end up answering?**

Yes: name them. Server-side fallback (beta) retries a refused request on another model, and each attempt is billed at the prices of the model that ran it. When you give the `fallbacks` field a list of named models, you know before sending the request which prices can apply.

The price of that predictability is upkeep. Once you name the models, keeping the list current is your responsibility. A list also doesn't limit how much a fallback model writes; for that, set `max_tokens` or `output_config.effort` on an entry.